**Q: A friend at another company says the Claude add-in connected to Microsoft Foundry by itself, but mine is waiting for me to fill something in. Is mine broken?**

Probably not. With Foundry direct, the path where Claude for Microsoft 365 calls your Microsoft Foundry resource directly, what you see depends on the admin's setup. If the admin pre-filled the Azure resource name and API key, the add-in connects automatically. If the admin enabled keyless sign-in, the add-in uses your Microsoft work account and no key is involved. When neither was set up, you enter the values that your IT team provided and select Connect, which matches what you describe.